Kenji supports a design agency whose devices have run several releases of Claude Desktop on third-party (3P). Designers report that the same previewed page in a Code session loads its outside images on some laptops and not on others.

Two version boundaries can explain this. Before Claude Desktop 6.6395.0, the egress allowlist, `allowedEgressHosts`, applied to previewed pages only while the built-in browser was on. From that version, where sessions run on the device, the list applies also while the browser is off, and requests to hosts other than `localhost` and the listed hosts are blocked.

In Claude Desktop 20.12914.0 or later, previewed pages have an extra source: if the built-in browser is on with the `block` policy, they can also load from the sites in `builtinBrowserAllowedDomains`. Kenji therefore compares each laptop's version, the browser's state and policy, and both lists.